Before a quarterly tools review, Tomasz, an operations manager at a design agency, is asked for an inventory of every add-on created under the agency's organization. He wonders whether the ones that designers made for themselves will be missing.

They are included. List Plugins in the Claude API returns the Plugins created under the organization:

```
GET /v1/organizations/plugins
```

The list draws on two places: the organization's own plugin marketplaces and members' personal plugin marketplaces. A Plugin that a designer keeps in a personal marketplace therefore appears alongside those in the agency's own marketplaces. Results are ordered newest first, so the most recently created Plugins come at the start of the inventory Tomasz builds and the oldest come at the end.